# Design note: preparing inputs for our Claude Security plugin scans

**Context.** We scan our repository with the Claude Security plugin in Claude Code. What a scan is told, and which code it is given, affects what it reports. These are our working rules.

**Rule 1: Supply system facts sparingly and accurately.** A scan accepts up to 10 named files from the folder being scanned, or notes that we type ourselves. We can give them when the scan asks or put them in the request:

```text
/claude-security scan this repository, and read docs/arch.md first
```

Only current, trusted material goes in, since a wrong statement can hide a vulnerability.

**Rule 2: Treat the README and `SECURITY.md` as scan inputs.** The scan weighs their statements about trusted users and intended behavior, so we keep both up to date.

**Rule 3: Decide what to commit and what to stash.** For a change scan, which the `/claude-security` menu offers when a branch has commits its base doesn't, we commit the edits under review and run `git stash -u` for the rest. That scan covers only the diff and lets us check a branch before merging. When uncommitted work needs examining, we use a full scan, which reads the working tree. One exception applies to stashing: if we want patches from a scan that was given named files, those files get committed, not stashed.

**Rule 4: Scan repeatedly.** Independent verifier agents analyze every finding before it reaches the report, which keeps reports short and worth reading. Scans remain nondeterministic, though, and two runs over the same code can surface different findings. We therefore scan regularly.